**Shift+Up/Down in Claude Code**

Shift+Up/Down is a keyboard shortcut for setting effort, added in Claude Code 2.1.354. Apple Terminal uses a different sequence: Ctrl+X, then = or -. The shortcut has limits. On clouds it works for the newest models only. It isn't available on the Claude apps gateway, nor on the Claude API with telemetry off. The changelog entry references anthropics/claude-code#61904.